A freight-tracking service uses one shared transport for carrier APIs and for Claude requests, and it runs tracing that hooks into `httpx`. The team upgrading the `anthropic` Python SDK from 0.x to 1.x is deciding whether to change imports file by file.

SDK 1.x runs on `httpx2`, the maintained fork of `httpx`. There are two ways to adapt: edit imports per module (such as `import httpx2 as httpx`), or call `httpx2.alias_httpx()`, which makes `import httpx` resolve to `httpx2` for the whole process.

The alias is the better choice for an application that shares clients, transports or exception types between the SDK and other `httpx` code. It also suits applications relying on tooling that patches `httpx` itself, such as tracing or APM instrumentation and HTTP mocking. This service meets both conditions, so the team puts the call at the very top of its entry point.